**Computer toolset: image dimensions pass through unchanged**

The beta computer toolset in Claude's Python and TypeScript SDKs applies no resizing to the images it handles, such as those your driver returns from `screenshot` and `zoom`. Each model has image limits, and the Claude API rejects any image above them. Since neither layer shrinks a picture for you, the developer must make sure every desktop image already fits the limits of the model in use.